**Q: What kind of wording in an invention disclosure would earn a novelty red flag from Anthropic's ip-legal invention-intake skill?**

The novelty screen of `/ip-legal:invention-intake`, in the claude-for-legal repository, lists four red flags (🔴). One is "We just applied [known technique] to [new domain]," for example taking gradient boosting and applying it to predicting customer churn. Another is "It's like [existing product] but for [X]," which the skill calls Uber-for-dog-walking framing. A third is the disclosure itself saying that competitors do something similar, which puts novelty in question. The last is a disclosure describing a feature of an existing public product with minor tuning. These come from the disclosure's own description, with no prior-art search.